**What kinds of edits should my code review flag as breaking Claude's thinking blocks?**

Flag anything that alters what precedes a block. On Claude models with preserved thinking, such as Claude Sonnet 5.6, the prefix check compares `system`, `tools`, and earlier messages with the record from when each thinking block was produced. These all count as a change:

- Rewording a tool description, even by a single word.
- Changing, inserting, moving, or deleting an earlier message, whatever its role.
- Changing text that comes before a thinking block inside that block's own message.

A helper that reorders two old messages or splices a note into the middle of history qualifies. Adding a new message at the end doesn't.